Session transcripts in Claude Managed Agents persist until you delete them, and this includes sessions that use async tools. A session is a stateful resource, which is why its transcript stays. Async tools, in beta on select models, let the agent work and respond while tool calls are in progress. The feature is not eligible for zero data retention (ZDR) unless the setup is self-hosted Managed Agents under Legacy ZDR.